**Somewhere to keep the vectors**

A computer science student named Tomás has turned his lecture notes into lists of numbers called embeddings. They sit in a plain Python list, and he has no way to ask which one is most like a given question.

What he lacks is a vector database, which stores embeddings and runs similarity searches over them. The RAG (Retrieval-Augmented Generation) walkthrough in the Claude Academy course "Claude with Amazon Bedrock" builds one from scratch as a custom Python class named `VectorIndex`. Two methods do the work: `add_vector` stores an embedding along with its text, and `search` finds the stored items most similar to a query embedding.

```python
store = VectorIndex()
store.add_vector(embedding, {"content": chunk})
results = store.search(user_embedding, 2)
```

Here `embedding` is the vector for one passage, `chunk` is that passage's text, and `user_embedding` is the vector for the question.